A controller at a small catering company is auditing her team's Claude skills. She wants a quick way to spot the ones that pull a balance sheet, overdue customer balances or sales summaries.

In the "[Retiring] Intuit QuickBooks" connector, the listed accounting tools share the prefix `qbo_accounting_`:

- `qbo_accounting_get_balance_sheet`
- `qbo_accounting_get_ar_aging_summary`
- `qbo_accounting_get_ar_aging_detail`
- `qbo_accounting_get_sales_by_customer_summary`
- `qbo_accounting_get_sales_by_product_summary`
- `qbo_accounting_get_product_service_list`

The `ar` in two of the names refers to A/R, or accounts receivable, and its aging comes in a summary and a detail version. Sales summaries come by customer and by product. All six names continue with `get` after the prefix.

The connector will stop working in January 2027, and "Intuit QuickBooks" is the connector to move to.